**Once the Wix plugin for Claude generates my site, I'm stuck making every change through chat, right?**

No. The marketplace listing for the Wix plugin describes two ways to edit a site. One is to keep working with your AI agent. The other is to open the site inside the Wix Harmony editor, which the listing says offers more AI tools along with drag and drop editing. The same listing says you can connect a custom domain to your site and manage everything in one place.